A marketing agency owner named Tobias came looking for help with billing, but most of his day in GoHighLevel is spent elsewhere: booking calls, moving deals along, answering client conversations and scheduling social posts. He wonders whether a billing plugin would leave the rest of that work untouched.

According to its listing in the Claude plugin marketplace, MakeBox's Invoices & Payments for GoHighLevel plugin is not limited to invoices and payments. It gives access to all MakeBox tools for GoHighLevel, which the listing counts at more than 700 actions. Those actions cover contacts, conversations, calendars, deals, workflows, emails, social posts, AI agents and more. So although the plugin's name points to billing, Tobias would get the same full set of MakeBox tools for his calendars, deals and social posts by adding it to Claude.